A consultant at an engineering firm has been handed a partner's plugin for formatting bids. Before uploading it to his company's Claude Enterprise organization, he wonders whether the security check will leave an extra copy of the plugin's files lying around afterwards.

It won't. Skill and plugin scanning, the Enterprise check for malicious content in uploaded or edited third-party skills and plugins, deletes the scanned copy once the scan finishes. Two things are retained: the result (pass, warn, or fail) and basic metadata. The cleanup happens without any step from him. Results are cached, so uploading the same skill a second time gives an answer almost instantly.

This applies to Enterprise plans in Claude, Claude Cowork, and Enterprise plugin marketplaces. Organizations with customer-managed encryption keys (CMEK), zero data retention (ZDR), or HIPAA configurations install skills and plugins without the scan.